**My agent calls a couple of tools before answering. Can I submit that whole back-and-forth as a Claude API batch to get the discount?**

The loop cannot run inside the batch. Batch requests are single-shot, so there is no mid-batch cycle of tool call, tool result and next turn.

Sometimes you can flatten the loop. Fetch up front the inputs the tools would have returned, put them in the request, and submit one self-contained call. For example, if the agent always looks up a record and a policy text, retrieve both beforehand and include them in the prompt. Flattening changes how the model reasons, so check the pass rate on your eval before adopting it.